Adspirer Marketing Analytics & Attribution, a plugin in the Claude marketplace, runs wasted-spend and anomaly analysis, all of it read-only. The analysis surfaces keywords, ad sets, ASINs (Amazon product identifiers) and placements that are spending without converting. It also flags sudden shifts in cost per click or conversion rate and compares performance against prior periods.